The advisor tool beta on the Claude Platform, announced April 9, 2026, lets Sonnet or Haiku run a task as executor and consult Opus as advisor. Getting started takes three steps. First, the developer adds the beta feature header:

```
anthropic-beta: advisor-tool-2026-03-01
```

Second, the `advisor_20260301` tool is added to the Messages API request. Third, the system prompt is modified for the use case. Anthropic recommends running an existing eval suite against three configurations: Sonnet solo, Sonnet executor with Opus advisor, and Opus solo.